**Q: Once Claude Code has cached our server-managed settings, does everything apply instantly on the next launch?**

Most of it does. Cached settings apply at startup while Claude Code fetches fresh ones in the background. These parts wait for the server to confirm the payload:

- Cached `modelPricing` and `managedMcpServers` values
- Withheld environment variables, such as proxy, endpoint and credential values
- Removal, repositioning or disabling of the built-in guard by a cached plugin list
- The organization standing of a plugin that only a cached list enables, on machines where an endpoint-managed source (MDM or a managed settings file) lists or enables plugins of its own

Anything withheld at startup stays withheld until a fetch succeeds.